**A misspelled or miscapitalized component name blocks a plugin**

A wrong letter or wrong case in a component's folder or file name is a blocking problem in the Claude plugin directory, so it has to be fixed before submission. A skill file saved as `skill.md`, for instance, doesn't match what Claude Code expects. Compare each component name in the plugin against the expected form, letter for letter, including `SKILL.md` in capitals and the lowercase folders `skills/` and `hooks/`.